A request to a Claude model that runs the preserved-thinking check (the verification of replayed thinking blocks) needs `thinking` type `adaptive` if it is going to carry binding settings. Acceptance depends on the `thinking` type of the request, and `adaptive` is the permitted type on all models that run the check. The object governed by this rule is `block_binding`, which travels with its beta header on the Claude API and should remain in requests when a conversation changes models.